**Q: An agent on our self-hosted Claude Managed Agents server misbehaved on Tuesday, so we paused it. Now ops wants to load Monday's backup. Pauses are a safety control, so surely they survive a restore?**

They don't. Restoring the database of a self-hosted Claude Managed Agents server undoes every pause that came after the backup, and the same goes for forced stops, archives and deletes. Monday's backup doesn't contain Tuesday's pause, so that agent comes back unpaused.

The way to keep the pause is to hold back the sandboxes until you have repeated those actions on the restored database. Bring up only the servers, pause the agent again, redo the stops, archives and deletes, and start sandboxes afterward. Whoever runs this needs an administrator's credential and a terminal, set up the same way as for pausing an agent.